**Why does Claude reject my Google Cloud KMS key when the IAM grants look fine?**

Check the key's labels. When you set up customer-managed encryption keys (CMEK) for Claude with Google Cloud KMS, permissions alone don't get a key through verification. The key must also carry an organization label named `anthropic-org-<ORGANIZATION_UUID>` whose value is `true`, and verification fails without it.

Replace `<ORGANIZATION_UUID>` with your Anthropic organization ID, written in lowercase. That ID is the UUID with no `org_` prefix. You can copy it from the Organization settings page in the Claude Console, or from **Organization and access** under **Organization settings** in claude.ai. If the label is already present, compare its name with your ID character by character and confirm that the value reads `true`.